`webinar:delete:panelist` is the granular OAuth scope listed for two Zoom webinar endpoints, Remove a panelist and Remove all panelists, in the granular-scopes reference of the Zoom plugin in Anthropic's knowledge-work-plugins repository. Its companions are `webinar:read:list_panelists`, for List panelists, and `webinar:write:panelist`, for Add panelists. All three panelist scopes also come with `:admin` and `:master` variants, such as `webinar:write:panelist:admin` and `webinar:write:panelist:master`.